Rally's MCP plugin in the Claude marketplace, rally-mcp, lists a group of recruiting and participant tools. The group includes `build_recruiting`, `check_recruiting_feasibility`, `build_external_panel_audience`, `decide_external_panel_applicants`, `create_population`, `add_people_to_study`, `append_note_to_participant` and `cancel_incentive`. They fit the plugin's stated role of connecting Rally to an agentic recruitment workflow. Anthropic does not control which tools developers make available, the listing warns.